No human approval stands between an MCP server and a wider token once step-up values are configured for workload authorization grants on self-hosted Claude Managed Agents. Any MCP server covered by an authorization server's entry can send an `insufficient_scope` error requesting values outside the credential's scope and, if that authorization server permits it, add them to any agent's token. The values open to such a request are the ones named in `allowed_step_up_scopes`, a list in the `agent_identity.wag.authorization_servers` entry that is unset by default.